**Why POST fails on an allowlisted Claude Tag host**

A `POST` to a host with a new Claude Tag domain entry isn't allowed at first, because the entry permits only `GET`, `HEAD`, and `OPTIONS` by default. This matters for an MCP server or `git clone`, both of which send `POST` requests. Selecting **All methods** or **Custom** widens the entry, while a regular expression like `^/api/` in **Path patterns (optional)** narrows it to certain paths. The default is called **Read-only**, and it's changed under **Advanced** in the **Add a domain** dialog.